**Questions and answers: querying S&P Global data for a funding digest**

*What kinds of requests is the funding-digest skill meant for?*
The skill, found in the partner-built S&P Global plugin of the anthropics/financial-services repository, turns recent funding activity into one PowerPoint slide. Its example prompts range from a single sector, as in "Summarize this week's funding in biotech" and "Quick deal flow slide for climate tech this month", to broad coverage, as in "What happened in venture this week across all sectors I follow?" and "Give me a weekly deal flow digest for AI and fintech".

*How does it cope with a very broad request?*
Once a multi-sector digest spans 100 or more companies, Claude is told to send all API calls in batches of 15–20. Notable deals get thorough treatment first, and complete coverage of minor deals is the lower priority.

*What if a sector turns up too few companies?*
Very thin results from competitor expansion suggest that the seed companies, the starting names from which competitors are found, are too niche. The remedy is to add 2–3 more well-known names and run the expansion again.

*Which funding tool should be trusted?*
The skill ranks `get_rounds_of_funding_from_identifiers` above `get_funding_summary_from_identifiers`. Errors or zeros from the summary tool call for a fallback to the rounds tool, and the summary tool is never to serve as the only data source.

*Why might a search for an investor's deals return nothing?*
The `role` parameter may be set to the wrong side of the transaction. Investor-perspective queries take `company_investing_in_round_of_funding`, while `company_raising_funds` is for the company that raises the money. The check applies in both directions.